**Design note: how Anthropic ran Terminal-Bench 3 on Claude Managed Agents**

Terminal-Bench is a public benchmark for agents that work in a terminal. Anthropic used version 3.0 to measure cost per task, running it on Claude Managed Agents on August 27 to 28, 2026.

*Tools.* The platform's built-in tools were swapped out for two custom tools: a shell and a file editor. The evaluation harness executed both inside each task's own container. Everything else stayed at the platform's default settings for external accounts.

*Sample.* Each model attempted all 74 tasks twice at `high` effort, which makes 148 attempts. A score is the raw pass rate over those attempts. One run alone can move by 5 to 11 points, so a small gap between single runs says little.

*Cost.* Usage records were re-priced request by request at list prices, assuming the 5-minute prompt cache lifetime. On that basis Claude Opus 4.7, Claude Opus 4.8 and Claude Opus 5 each landed between $8 and $15 per task. Claude Opus 4.7 finished 11 of its 148 attempts at its output cap.

*Environment.* Time limits were 2.5 times the benchmark's own, and each task received three times the memory it specifies. The agent had no general internet access, and eight tasks had no network at all.

*Limits on comparison.* These scores cannot be set beside the public Terminal-Bench leaderboard. They also cannot be matched against the Terminal-Bench 4.0 numbers in the Claude Opus 5.5 system card, because those come from Claude Code running at `max` effort.